**Do we need to stand up our own token-signing service before using Workload Identity Federation with the Claude API? We run on Azure and Kubernetes.**

Usually not. On most platforms the workload can already obtain the JWT that federation needs. On Azure it comes from the Instance Metadata Service (IMDS), and on Kubernetes it is a projected service-account token. Google Cloud workloads get one from the metadata server, and GitHub Actions jobs use the GitHub Actions OIDC endpoint.

Inside that JWT, the claims do different jobs. The `iss` claim identifies the provider that issued the token, while `sub` and the other claims identify the specific workload. The Anthropic SDK exchanges this JWT for an Anthropic access token.